A professor who trains future teachers wants her students to critique a machine-written lesson for how well it is designed to teach, leaving layout and length aside. She needs a list of what to look for.

The Pedagogy bucket, marked `P`, in the rubrics of Anthropic's k12-teacher-skills repository covers this. It is one of four buckets in the P/R/O/M framework, alongside Rigor, Output/Formatting and Model Scaffolding. Pedagogy criteria evaluate whether an output reflects sound instructional design in six areas: standards alignment, prerequisite and forward connections, appropriate instructional model, discourse structures, attention to student struggle, and visual/representational choices.

The repository's evals README describes these as the criteria most directly grounded in curriculum research and learning science. The rubrics are designed for LLM-as-judge prompts, in which a language model does the scoring, but human evaluators such as her students can also apply them.